# How to connect Claude Desktop to a Claude apps gateway

Claude Desktop can use the same Claude apps gateway as the Claude Code CLI. The gateway is the self-hosted service that signs developers in through your identity provider (IdP) and forwards their requests to your model provider. Desktop is pointed at it with a different MDM key from the CLI's.

1. **Check the server.** The gateway server must run Claude Code v2.1.203 or later.
2. **Set the bootstrap address.** In Claude Desktop's managed configuration, set `bootstrapUrl` to `<listen.public_url>/user/bootstrap`. If `listen.public_url` is `https://claude-gateway.internal.example.com`, the value is:

   ```
   https://claude-gateway.internal.example.com/user/bootstrap
   ```

3. **Opt the policy in.** Add a `desktop` key to the user's gateway policy.
4. **Have the developer sign in.** Claude Desktop runs the same browser SSO step as the CLI, against the gateway's IdP, and then fetches its configuration from the gateway.

## What to expect afterward

Model requests from every enabled tab in Claude Desktop travel through the gateway, and model access follows the per-group rules that already govern the CLI. Tell people who use both tools that the sign-ins are separate: they sign in once in the CLI and once in Claude Desktop.

Telemetry needs a separate check. In the embedded Claude Code sessions that Claude Desktop launches, the CLI exports to whichever `OTEL_EXPORTER_OTLP_ENDPOINT` is configured. The gateway session token accompanies those exports only if that endpoint is the gateway itself, and exports bound for any other address go without it.